**Errata for our internal wiki page on Claude coding agents**

Five statements on the page were wrong. Corrections apply to Claude Platform and the Messages API.

**Erratum 1.** The page called `budget_tokens` a general thinking setting. Thinking is Claude working through a problem in thinking blocks before answering, and it has separate modes. `budget_tokens` belongs to extended thinking, the manual mode with a fixed budget on every request. Adaptive thinking lets Claude choose per request whether and how much to think. The page also said thinking can always be disabled, but only some models allow that.

**Erratum 2.** Editing the system prompt midway is not harmless. Under preserved thinking, a change to the system prompt, tools or earlier messages ahead of a thinking block means Claude stops using that block. The current model must also be able to read it.

**Erratum 3.** Compaction does not always erase recent detail. On-demand compaction replaces earlier messages with a requested summary, and its keep-tail form retains the last few turns word for word. On models with preserved thinking, thinking blocks in the kept turns can stay valid under stated conditions.

**Erratum 4.** The bash and code execution tools are different. The first lets Claude request shell commands in a bash session whose state carries between commands. The second runs Python and Bash code in a sandboxed container.

**Erratum 5.** The text editor and memory tools were swapped. The Anthropic-defined text editor tool views, creates and edits text files. The memory tool keeps information across conversations in a directory of memory files.